**I like auto mode in Claude Code, but I want to sign off on pushes and PRs myself. Can I do that without turning it off?**

Yes. The most direct way is `permissions.ask`, a list of rules that trigger a prompt. Add this to your settings:

```json
{
  "permissions": {
    "ask": [
      "Bash(git push *)",
      "Bash(gh pr create *)"
    ]
  }
}
```

Claude Code evaluates these rules before auto mode's classifier, the step that otherwise approves or blocks tool calls. By default you therefore see a prompt, and the classifier cannot auto-approve a matching action. Everything else keeps running in auto mode. One limit applies: the rules match only commands that begin with `git push` or `gh pr create`, so a form like `git -C <dir> push` isn't caught.